Marta is a platform engineer at a logistics company, planning one agent that works with files, reaches several internal services and calls a few functions her team wrote. Her spreadsheet of capabilities keeps growing, and she needs to know where they are declared and how many fit.

For Managed Agents, all of them go in the optional `tools` array of the Claude API's Create Agent endpoint (`POST /v1/agents`). Each entry is one of three kinds of tool configuration: the built-in agent toolset, an MCP toolset for a connected MCP server, or a custom tool.

An agent may have at most 256 tools, counted across all toolsets combined. Marta therefore adds up the built-in tools, the MCP tools and her custom tools against a single total, rather than allowing 256 for each kind. Because the endpoint is in beta, requests must send `managed-agents-2026-04-01` in the `anthropic-beta` header.